**Who actually sends the paychecks**

Two sisters each own a hardware store. One uses Gusto, the other uses QuickBooks Payroll, and both wonder whether connecting their system means Claude will send out pay by itself.

Under the payroll-prep skill in Anthropic's small-business plugin, the owner submits payroll in either system. In Gusto, Claude stages the approved run and leaves the `run_payroll` tool alone. The skill describes it as "the owner's button, in Gusto."

QuickBooks Payroll works differently. The skill says that connector holds reads, namely roster, rates, schedules, readiness and last run, and has no write for staging a run. The outcome there is a validated run sheet, the checked person-by-person record of hours and pay, which the owner keys in. The skill describes this as what the connector holds today and says it is not a lesser path.